**Effort sweep after moving to Claude Opus 5**

An effort sweep means running your own evals at several settings of the effort parameter, which controls how much the model thinks, and comparing the results. If your effort defaults for Claude Opus 5 were carried over from a prior model, re-run the sweep. Claude Opus 5 defaults to `high`, produces strong quality at `low` and `medium`, and offers `xhigh` for demanding coding and agentic work.